To protect its savings on repeated input, a warehouse inventory agent was restricted to ten simultaneous stock lookups per turn. The developer had read that Claude API prompt caching, which reuses a processed prompt prefix, searches back only 20 positions from a `cache_control` breakpoint for a previous entry, and assumed every lookup used one up.

The cap is unnecessary. On the Claude API, a run of consecutive `tool_use` blocks (the model's tool calls) counts as one position, and a run of consecutive `tool_result` blocks (the answers sent back) also counts as one. Fifty parallel lookups therefore leave the previous request's entry inside the window.

Sequential work is different. When the agent calls a tool, reads the result and calls again many times over, the turn can still exceed 20 positions and cause a silent miss.